**Q: What does `url_not_in_prior_context` mean, and what should my client do about it? We run self-hosted Claude Managed Agents.**

That error comes from the `web_fetch` tool, which fetches only URLs that came from certain sources. The address that the agent tried didn't qualify. Have your client include the URL in a user message to the session, and let the agent fetch it again.

Should the fetch fail even after that, find out whether the page redirects to another site. When it does, the original link isn't enough. Work out where the redirect ends and send that final URL in the user message instead.